Which office file formats can a construction bidding tool get from Claude without writing its own generators? The developer has a list from the estimators: a cost spreadsheet, an editable proposal, a client walkthrough deck and a printable bid summary.

Anthropic offers four pre-built Agent Skills in the Claude API, which are add-ons that give Claude specialized expertise for a task. They line up with the list as follows:

- The cost spreadsheet goes to Excel, `xlsx`, which creates and analyzes spreadsheets.
- The proposal goes to Word, `docx`, which creates and edits documents.
- The walkthrough deck goes to PowerPoint, `pptx`, which creates and edits presentations.
- The bid summary goes to PDF, `pdf`, which generates PDF documents.

Each short identifier is the `skill_id` value placed under `container.skills` in a Messages API request, with `type` set to `"anthropic"`. The request must also enable the code execution tool.